**Does the data sharing procedure for Claude Opus 5.6 carry over to every model with the 30-day retention rule on Google's platform?**

Don't assume so. Turning on data sharing is how Claude Opus 5.6 meets the rule on Claude Models on Google Cloud (Google managed). Models under this rule are called Covered Models, and they require 30-day retention unless you qualify for zero data retention. For any Covered Model other than Claude Opus 5.6, go to Google Cloud's "Anthropic's Claude on Google Cloud models" documentation, open that model's page, and follow the steps there to enable it.

Google Cloud governs data handling for this offering, and its "Agent Platform and zero data retention" page has the details.